**My coworker tests prompts in Claude Code and I call the Messages API directly. With Claude Opus 4.8, are we starting from different effort levels?**

Not if both of you are on the defaults. As of the model's launch on May 28, 2026, the effort parameter on Claude Opus 4.8 defaulted to `high` across all surfaces, and that explicitly included both Claude Code and the Messages API. A Messages API request to `claude-opus-4-8` that didn't specify effort ran at `high`, and so did Claude Opus 4.8 in Claude Code when nobody had changed the level. If your two setups use different effort levels, look for a place where one of you overrode the default.